**Leaving the caller's own address off an enforced IP allowlist**

If an organization's IP allowlist is enforced and a request to the beta Claude API supplies a new list that omits the very address the request was sent from, the API answers with HTTP status 400. The caller can read that address in the error's details, in a string field named `current_ip`. This situation has its own error code:

```
error_code: "ip_allowlist_would_lock_out"
```